A marketing lead at a company that sells both to consumers and to businesses needs to check, before adopting any assistant, that it reaches every channel on her plan. The Adspirer plugin on the Claude marketplace sorts its coverage by type of advertising. Its listing places search and shopping on Google Ads and Bing Ads. Paid social runs on Facebook Ads Manager, Instagram and TikTok. Business-to-business (B2B) lead generation is on LinkedIn. Retail media covers Amazon PPC (pay-per-click) and Walmart Connect. ChatGPT Ads is included as well. She can go down her plan line by line: consumer search and social, LinkedIn for business leads, and the two retail platforms all appear in what Adspirer's listing says one agent covers.